A hotel group's platform team is handing the concierge Slack channel over to front-desk managers, who will adjust Claude there by hand in claude.ai. The team wants the channel out of its Terraform code, with Claude's memory and the attached Bundle left as they are.

Simply deleting the blocks would do damage. For Claude Tag (beta, Claude Enterprise organizations only), destroying `anthropic_beta_claude_tag_slack_channel` removes the channel with its sessions and memory, and destroying `anthropic_beta_claude_tag_bundle_target`, the resource that attaches a Bundle to a channel or workspace, detaches the Bundle.

There are two ways to stop managing either resource while keeping what it represents. One is a Terraform `removed` block. The other is to run `terraform state rm` for the resource and only then delete its block; the order matters. The channel resource's `deletion_protection` argument blocks neither method.